An `org_security_control_attestation_updated` activity in the Activity Feed of Anthropic's Compliance API concerns an organization's attestation for a security control on the Security posture page. It records that someone recorded, changed, saved again, or cleared that attestation, or that the attestation ended automatically. Its `actor` shows the origin: `user_actor` for a person's change and `system_actor` for an automatic one, such as an activity whose `action` is `lapsed`.